Does a 4-series Opus request get the model it names? On the Claude API the answer depends on the version. "Opus 4," "opus 4.0" and "opus 4.1" name retired models, so the suggestion is `claude-opus-5-6` (Claude Opus 5.6). "Opus 4.6," "opus 4.7" and "opus 4.8" are filled as asked, with `claude-opus-4-6`, `claude-opus-4-7` and `claude-opus-4-8` respectively.